**We have a product about to launch and, separately, an engineer's new invention write-up. Which `ip-legal` skills fit those two situations?**

Use fto-triage for the launch and invention-intake for the write-up. Both belong to the `ip-legal` plugin in Anthropic's claude-for-legal repository. FTO stands for freedom to operate, the question of whether someone else's patent blocks your product, and fto-triage flags the references an attorney should read before launch. The invention-intake skill gives an invention disclosure a first-pass patentability screen on six points: novelty, obviousness, §101, bar dates, detectability and strategic value. Neither skill drafts patent claims, which the plugin leaves to a patent agent or patent attorney.